A sync client can tell whether a memory in a Claude API memory store (beta) has changed without downloading its text. Even a response that uses `view=basic` and returns `content` as `null` still reports the content's size in UTF-8 bytes and a hash of the content. Those values arrive in `content_size_bytes` and `content_sha256`, which are set under both the `basic` and `full` views.